**Partial or full block: swapping an advisor without losing settings**

Sending a partial block while changing an advisor's model is safe for one block type and resets settings for the other. In the Claude Managed Agents beta, the advisor is the second model an agent consults, and it is changed through the agent's `multiagent` block. If omitted settings fall back to defaults, so that the entire retrieved block must go back with the new advisor model, the type is `coordinator`. If `type` plus `advisor` is enough and the agent retains everything else in the block, the type is `multiagent_20261001`.